An operations team's incident investigator runs on Claude Opus 4.7. It hands log searches to helper agents, calls monitoring tools, and assembles a root-cause report. The team just raised effort, the `output_config.effort` setting that controls token spending, to `xhigh`, but the output limit is still the small number copied from an early chat prototype.

That limit is `max_tokens`, and it should change together with effort. When Claude Opus 4.7 runs at `xhigh` or `max` effort, set a large `max_tokens` so the model has room to think and to act across subagents and tool calls. A limit sized for short chat replies leaves little of that room.

A reasonable default is to start at 64k tokens and tune from there. The team can begin at that figure, watch how real investigations go, and adjust the number up or down.